Two logs disagree, or seem to. The Python service behind a museum's audio-guide scripts records `permission_error` for a failed Claude API call, while the network proxy records 403 at the same second. A new developer wonders whether these are two separate problems.

They are one response. In the Claude API, the error type `"permission_error"` is HTTP 403, and it means the request is not allowed for this credential. The type string is the name the API gives an error, and the Python SDK exposes it as `.type`:

```python
except anthropic.APIStatusError as e:
    if e.type == "permission_error":
        print(e.status_code)   # 403
```

Catching `anthropic.PermissionDeniedError` targets the same status. A 403 is not retryable. It also differs from its neighbours: an invalid or missing key is `"authentication_error"` (401), and a payment problem is `"billing_error"` (402).